**Pointing an OAuth vault credential at a different MCP server**

Moving an OAuth vault credential to another MCP server address replaces the credential: Terraform destroys the existing `anthropic_beta_vault_credential` resource and creates a new one. The Anthropic Terraform provider has no in-place update for the server address. That address is a sensitive string naming the server the credential authenticates against, and it is set in `auth.mcp_oauth.mcp_server_url`.

```terraform
mcp_oauth = {
  # Changing this value destroys and re-creates the resource.
  mcp_server_url = "https://example-server.modelcontextprotocol.io/sse"
}
```